**Practice problems: pick the prompt cache lifetime**

Each problem describes a Claude API workload with a cached prompt prefix. The options are the default 5-minute TTL (time to live), written at 1.25× base input price, and the 1-hour TTL, written at 2×.

**Problem 1.** A request to Claude Opus 5.5 reads a 5-minute entry at 14:00 and generates until 14:04. When must the next request start to hit the cache?

*Answer:* By about 14:05. The clock began when the request started at 14:00, and four of the five minutes were used up while output was being generated.

**Problem 2.** A test-fixing agent on Claude Sonnet 5.5 runs turns back to back, each generating for around 40 seconds. An engineer suggests `"ttl": "1h"` as a safety margin.

*Answer:* Decline. Each turn already renews the entry, so the 5-minute TTL is strictly cheaper, and the change would bring only the 2× write price.

**Problem 3.** A dashboard summary on Claude Opus 5.6 is requested roughly every three hours.

*Answer:* Neither TTL helps directly once starts are more than an hour apart. Either pre-warm, meaning re-warm the cache on a schedule, or accept the cold miss.

**Problem 4.** A grader on Claude Fable 5.2 runs every 25 minutes and sets `output_config.format`.

*Answer:* Use the 1-hour TTL. On Claude Fable 5.2, Claude Fable 5.1 and their Mythos counterparts, such a gap is usually covered more cheaply by re-sending the last request with `max_tokens: 0`, but that keep-alive is rejected with structured outputs. A request inside Message Batches has the same limit and the same answer.